**Q: What does an entry in the self-hosted Agent Proxy's secrets file look like? Any naming rules?**

Each entry in the YAML file is keyed by an id of up to 256 letters, digits, `.`, `_`, and `-`. Under the id go `material`, which names where the value is, and `allowed_hosts`, which lists the hosts it may go to. This entry sends an API token from a file to `api.example.com`:

```yaml
example-api-token:
  material: file:/etc/agent-proxy/secrets/example-api-token
  allowed_hosts: [api.example.com]
```

The id is what a secret reference on claude.ai names. A credential saved as `secret:example-api-token` makes the proxy read its value from that file, and the proxy adds the value only to requests to `api.example.com`.